**Q: What is Supermetrics Studio, and does Claude already monitor campaigns unprompted through Supermetrics?**

Supermetrics Studio was a recent product release at the time of Anthropic's case study on Supermetrics. It turns marketing analysis into something clients can share and edit. Unprompted monitoring was described as the next step and not as an existing capability. Supermetrics planned to give customers the ability to monitor performance across every channel, form recommendations and act within guardrails that the marketer sets, rather than Claude waiting to be asked. Founder and co-CEO Mikael Thuneberg called it "the expansion from insight to action we've been building toward."